A logistics company runs a C# shipment-tracking service that trades a JWT from its identity provider for a short-lived Anthropic token. When that trade fails, the service logs only "login failed", and the developer wants to record something more useful.

This trade is the Workload Identity Federation (WIF) token exchange at `POST /v1/oauth/token`, which returns errors in the standard Claude API error shape. The SDK reports a failure as `WorkloadIdentityError`, with different types in five languages:

| Language | Type |
| --- | --- |
| Ruby | `Anthropic::Credentials::WorkloadIdentityError` |
| Go | `error` |
| Java | `UnexpectedStatusCodeException` |
| C# | `WorkloadIdentityException` |
| PHP | `OAuthException` |

The C# service should catch `WorkloadIdentityException` and log the HTTP status and the response body's error details. It will not get a request ID. Every SDK except C# and PHP supplies one, either on the error, in the exception's response headers, or in the error's message.